Right after installing a chat-bot plugin, a graduate student goes looking for its settings folder and finds nothing. She wonders whether the install failed.

With the Telegram plugin from Anthropic's claude-plugins-official repository, this can be normal. The channels directory might not exist until the plugin's server has run, and the `/telegram:configure` skill treats a missing file as "not configured" rather than as an error.

Two files belong in the state directory, which defaults to `~/.claude/channels/telegram`. The `.env` file holds `TELEGRAM_BOT_TOKEN`, the token from BotFather. The `access.json` file holds the access policy, which governs who can reach the bot. When `access.json` is missing, the defaults apply: `dmPolicy: "pairing"` and an empty allowlist. Her next move is to run `/telegram:configure <token>`, which creates the directory and writes `.env`.